**Q: We've been trying out a few finance plugins for Claude, and my understanding is that the Zoho Invoice one can automate our invoicing, but only if it's been given the right permissions. Have I got that right?**

That matches what its Claude marketplace listing says. The Zoho Invoice MCP connector, which lets AI assistants manage invoicing and payment data using natural language, is described there in these words: "With the required permissions, it can automate invoicing and related financial operations." The claim therefore reaches beyond invoicing itself to related financial operations, and it is conditional on the connector having the permissions it needs. The listing does not spell out which permissions those are.